**What does `role` do in `get_rounds_of_funding_from_identifiers`?**

It sets whose side of a funding round you are asking about. The funding-digest skill in the S&P Global plugin (anthropics/financial-services repository) describes two values:

- `company_raising_funds` gives the company perspective: "What rounds did X raise?"
- `company_investing_in_round_of_funding` gives the investor perspective: "What did investor Y invest in?"

The skill calls this parameter critical and warns that the wrong role returns empty results silently, so nothing in the response signals the mistake.